A procurement tool lets Claude draft and submit purchase orders. Its wish list has five items: a buyer approves each order, every step goes into the team's own log format, some tools run only under certain conditions, failed tool results get caught, and long outputs get reshaped before Claude sees them.

On the Claude Messages API these needs split in two. Human-in-the-loop approval, custom logging and conditional execution are the cases where a manual agentic loop is recommended: your code calls the API, runs the tools and sends results back.

The last two items would not justify a manual loop alone. The SDK tool runner, the beta helper that automates the loop, covers error interception and result modification. It lets you inspect a tool result before it returns to Claude with `generate_tool_call_response()` or `generateToolResponse()`, and mutate it. Because this product needs the first three, it should use the manual loop.